**`session_id` and later rewinds in the Claude Agent SDK**

`message.session_id` identifies an agent session, and saving it lets you resume that session to rewind files after the run has finished. Python reads it from a `ResultMessage` while iterating the response:

```python
if isinstance(message, ResultMessage):
    session_id = message.session_id
```

TypeScript reads it from any streamed message that has the field:

```typescript
if ("session_id" in message) {
  sessionId = message.session_id;
}
```

File checkpoints are tied to the session that created them. The saved value goes into the `resume` option, with file checkpointing enabled.